**Is there a Haiku or version 4 model that can pause and resume?**

There is one of each: `claude-haiku-5-5` is the sole Haiku model and `claude-opus-4-8` the sole version 4 model on the supported list. The other Opus choices are `claude-opus-5`, `claude-opus-5-5` and `claude-opus-5-6`. Sonnet users can pick `claude-sonnet-5`, `claude-sonnet-5-5` or `claude-sonnet-5-6`. The list also covers `claude-mythos-5`, `claude-mythos-5-1`, `claude-mythos-5-2`, `claude-fable-5`, `claude-fable-5-1` and `claude-fable-5-2`. All of these work with the Claude Platform beta feature called Resumable Messages.